Priya maintains a desktop chat client that connects to Model Context Protocol (MCP) servers. One server asks her client to run a prompt through a language model, and she isn't sure what to send back. Her first attempt returns only the generated text.

The server's request is `sampling/createMessage`, and in MCP schema version 2026-07-28 the client answers it with a `CreateMessageResult`. Three fields are required: `model`, a string naming the model that generated the message; `role`, of type `Role`; and `content`. Two are optional: `stopReason`, a string, and `_meta`, a `MetaObject`.

```ts
interface CreateMessageResult {
  model: string;
  stopReason?: string;
  role: Role;
  content: SamplingMessageContentBlock | SamplingMessageContentBlock[];
  _meta?: MetaObject;
}
```

Priya's reply lacked `model` and `role`. The type is deprecated as of protocol version 2026-07-28 (SEP-2577), although it stays in the specification for at least twelve months.